The ticket for a tractor-rental cooperative's new joining flow is about to be closed. Everything passed on the test server, and the developer assumes that farmers adding the connector in Claude will now be offered their Claude account as a login.

Passing on a test server doesn't switch that on. In connector sign-up with Claude, part of the beta service for signing in with Claude, the offer is a dialog box with **Continue with Claude**, shown when someone adds your connector from the Connectors Directory or a chat suggestion. It stays off for your listing until you test it with the listing and ask Anthropic to turn it on.

The cooperative's plan therefore needs two more tasks, the listing test and the request to Anthropic. Keep the regular login page working afterward, because some people never see the dialog box.